**Starting points for building an MCP App**

The guide "Add an interactive UI to your MCP server" in the Claude docs adds a one-tool MCP App to the docs' quickstart MCP server. It uses plain JavaScript and has no build step. An MCP App is interactive UI that your MCP server renders inside a Claude conversation. For other approaches, the modelcontextprotocol/ext-apps repository on GitHub holds example implementations in vanilla JS, React, Vue, Svelte, and more.